Before any large change, Fatima's team has Claude Code work out a plan. She then copies the text into a document in the codebase by hand, because she wants plans to sit next to the code they describe.

A single setting removes the copying. Claude Code's `plansDirectory` key names the directory for plan files, and the value `"./plans"` keeps them inside the repository. Fatima adds it to the team's shared settings file, `.claude/settings.json`, saved at the top of the repository:

```json
{
  "plansDirectory": "./plans"
}
```

She commits the file so that everyone who clones the repository gets the setting. If the file already holds keys such as `permissions` or `hooks`, `plansDirectory` goes beside them at the top level. She leaves out any explanatory note, because Claude Code doesn't accept comments in a settings file.